**Q: I'm working through the StockPilot workshop and trying to follow where the reorder-policy skill gets its numbers. Average daily sales is taken over the last 30 days, isn't it?**

No, the window is 14 days. The reorder-policy skill in Anthropic's `anthropics/cwc-workshops` repository defines `avg_daily_sales` as the mean of `units_sold` over the last 14 days in `/mnt/user/data/sales_history.csv`. The number 30 appears elsewhere in the skill, as the days of cover that an order targets.

Two more inputs come from CSV files. Claude is told to read `on_hand` from the SKU's latest row in `/mnt/user/data/stock_levels.csv`, summed across warehouses unless the task is warehouse-specific, and to read `reorder_point` from `/mnt/user/data/products.csv`.